Building and scoring target-disease associations, which are links between a drug target and a disease, can be done by integrating datasets that are publicly available. A listing in the Claude marketplace attributes this method to the Open Targets Platform. The stated purpose is to support identifying potential therapeutic drug targets systematically and putting them in order of priority, and the listing characterises the platform as a comprehensive tool for that work.